`onAuthenticationReturn(AuthResult ret)` is the callback in which the bot joins its meeting, in the Zoom Meeting SDK for Linux quick start from the Zoom plugin's `meeting-sdk/linux` skill (anthropics/knowledge-work-plugins). The join happens only when `ret` equals `AUTHRET_SUCCESS`. The bot then sets the user type to `SDK_UT_WITHOUT_LOGIN`, fills the fields under `param.withoutloginuserJoin`, and passes the `JoinParam` to `meeting_service->Join`.

```cpp
void onAuthenticationReturn(AuthResult ret) {
    if (ret == AUTHRET_SUCCESS) {
        JoinParam join_param;
        join_param.userType = SDK_UT_WITHOUT_LOGIN;

        auto& params = join_param.param.withoutloginuserJoin;
        params.meetingNumber = 1234567890;
        params.userName = "Bot";
        params.psw = "password";
        params.isVideoOff = true;
        params.isAudioOff = false;

        meeting_service->Join(join_param);
    }
}
```